`session` is an optional query parameter of `vscode://anthropic.claude-code/open`, the URL that opens a Claude Code tab in VS Code. It takes the ID of a session to resume, and that session comes from the folder open in VS Code. If the session isn't found, a fresh conversation starts. In this form, `<session-id>` stands for the real ID:

```text
vscode://anthropic.claude-code/open?session=<session-id>
```